Section 7.2 of the NIH/FDA clinical trial protocol template bundled with Anthropic's clinical-trial-protocol skill says it is important to capture the reason for a withdrawal or discontinuation, because the reason may affect whether the participant's data are included in the analysis of results. If replacement is allowed, 7.2 should discuss replacing participants who withdraw or discontinue early. It should not cover how those participants are handled in the analysis of study data, which goes in Section 9 on statistics.